**How to put Claude to work on an investment firm's legal documents**

Anthropic's guide "The AI investment firm" describes two document workflows for counsel. The type of document determines which one applies.

**For a trading or deal agreement**

1. Have Claude check the agreement against the firm's playbook.
2. Have it flag the places where the agreement deviates from the playbook.
3. Have it draft redlines, which are marked-up proposed changes to the text.

Anthropic's open-source legal plugin, which is made for Claude and Claude Code, includes a ready-made command for this review.

**For a side letter or a limited partnership agreement (LPA)**

1. Have Claude extract the document's terms into an obligations matrix, which the guide presents as the way to track investor obligations.
2. Use the matrix for the three purposes that the guide names: most-favored-nation elections, fee checks, and investor reporting.

The two workflows produce different things. Agreement review ends in flagged deviations and draft redlines, while the work on side letters and LPAs ends in a matrix that the team uses.

**What the guide says results**

For counsel, the stated outcome is more time to spend on negotiation. The guide lists this with two other outcomes of using Claude in compliance and legal work: compliance officers can concentrate on deciding cases and not on assembling them, and the firm holds a record of its AI use.